**Q: If the Claude API returns an enum value or field that the installed TypeScript SDK has never seen, the SDK code is supposed to let it through rather than throw. Have I got that right?**

Yes, with one exception. The CLAUDE.md of anthropic-sdk-typescript says never to fail on data the current version doesn't recognize, because the API adds enum members, union variants and fields, and a new one has to flow through the user's process. Code handles the cases it knows and passes the rest through untouched. This matters above all in streaming and middleware code, where a failure tears down the caller's response. The exception is a permission or security decision, which treats an unrecognized value as a denial.